For a custom single-cell workflow that needs clustering, scoring, marker genes and saved output, the scvi-tools skill in Anthropic's bio-research plugin has one importable function per task. Neighbors, UMAP and Leiden are bundled in `quick_clustering()`. Integration metrics come from `evaluate_integration()`, and markers from differential expression are pulled out by `get_marker_genes()`. Storing the model, data and plots is handled by `save_results()`. The file that holds these four functions is `scripts/model_utils.py`.